Before each language lesson, Tariq's students keep asking whether their headsets work. He wants his Windows app to have a preferences screen for sound, picture and sharing, along with a way to try out audio equipment.

The Zoom Video SDK for Windows has a group of settings helpers for this, listed in the partner-built Zoom plugin's Windows API reference (anthropics/knowledge-work-plugins). There are four. `IZoomVideoSDKAudioSettingHelper` handles audio settings, `IZoomVideoSDKVideoSettingHelper` handles video settings, and `IZoomVideoSDKShareSettingHelper` handles share settings. The fourth, `IZoomVideoSDKTestAudioDeviceHelper`, is for audio device testing, which is the class Tariq needs for the headset check.

These differ from the similarly named feature helpers. `IZoomVideoSDKAudioHelper` provides audio controls such as `startAudio()` and `muteAudio(user)`, `IZoomVideoSDKVideoHelper` provides camera controls such as `startVideo()`, and `IZoomVideoSDKShareHelper` provides screen sharing. The classes with `Setting` in their names hold the settings.